**Lookup for my channel's `slch_` ID came back empty. Dead end?**

No. In the Claude Tag API (beta, Claude Enterprise organizations only), a channel's `slch_` ID comes from a lookup by Slack ID. If your organization uses a Slack Enterprise Grid, repeat the lookup with the Grid's ID before giving up. If that finds nothing either, read the channel's workspace with inherited values instead, by setting `include_inherited` to `true`. A channel that isn't set up stores no settings of its own and follows its workspace, so the workspace read tells you what it follows.